**Always allow for managed MCP tools on SSH hosts**

**Always allow** is a choice on the MCP tool approval prompt. In Claude Desktop on 3P, version 20.10192.0 or later, a user can pick it in a Code session on an SSH host for a tool from a server listed in `managedMcpServers`, other than a built-in connector's write tool. Claude Desktop retains that approval for later sessions on the same host when the connection uses the device's OpenSSH client. With the app's built-in SSH client, it ends with the session. A change to how the server's entry connects, such as a new address, makes Claude ask again.